**Q: Isn't Opus the one you save for rare, very hard problems? I've been avoiding it in my Claude API code.**

Opus is the default, not the exception. For most Claude API tasks, `claude-opus-5-6` is the model to start from. Its price is $4.00 per 1M input tokens and $20.00 per 1M output tokens, so 200,000 input tokens plus 10,000 output tokens come to $0.80 + $0.20 = $1.00.

```python
response = client.messages.create(
    model="claude-opus-5-6",
    max_tokens=16000,
    messages=[{"role": "user", "content": "Explain how database indexes work"}]
)
```

That is a standard Python SDK call. Move away from Opus when the workload gives you a reason: `claude-sonnet-5-6` suits high-volume production traffic, and `claude-haiku-5-5` is only for simple, speed-critical tasks.